The Payhawk plugin for Claude supports finance teams at month-end close. Its marketplace listing says teams can close the month "without hopping between screens". Through Claude, they can find close blockers, uncoded or unexported items, failed exports and missing documents. The plugin, which brings Payhawk's spend management into Claude, also lets finance teams review expenses and recode them.